**The `scroll` member tool**

`scroll` is a member of the Claude API computer use toolset `computer_toolset_20260801`. It takes `scroll_direction` (`"up"`, `"down"`, `"left"` or `"right"`) and `scroll_amount`, the number of scroll-wheel clicks. An optional `coordinate` says where to scroll; otherwise the current cursor position is used. Modifier keys can be given in the optional `text`.

```json
{
  "type": "tool_use",
  "id": "toolu_01Yc5h8UmZ2xNv4qA7bP9fRd",
  "name": "scroll",
  "toolset_name": "computer",
  "input": { "coordinate": [500, 400], "scroll_direction": "down", "scroll_amount": 3 }
}
```